**Following AWS's documentation to set up agent tools**

Sometimes the instructions for setting up where an agent's tools run come from AWS. That is the case on the platform where AWS itself operates Claude Managed Agents (beta), and where the built-in tools run on a machine of yours or inside your AWS account. The platform is Amazon Bedrock. Developers using Claude Platform on AWS are in a different situation, since Anthropic is the operator there.